**Can my research agent see files that my writer agent creates?**

Both run in one multiagent session on Claude Managed Agents (beta). I gave them different tools, so I figured their files and secrets were separate as well.

**Answer:** They are not separate. Every agent in one multiagent session uses the same sandbox, the same files, and the same vault credentials. Dividing reading from acting inside a single session keeps apart only two things: each agent's tools and each agent's conversation.

When you need a firmer boundary, run two sessions, each with its own environment and its own vault. Put your application between them and let it carry across only fixed fields. An order ID is a good example of such a field.